Lena edits a trade magazine and invited an outside contributor by email to a doc made with Claude Docs. The contributor mentions that his own Claude helped tighten a paragraph, and Lena asks her Owner whether that can be switched off alone. It can't.

On Claude Team and Enterprise plans, people invited to such a doc can ask their own Claude to work on it, limited to the access they were given. Whatever their Claude reads becomes part of a chat in their account, and Claude may save short facts from it to their memory. No separate setting governs this. The available control is Email invitations outside your organization in Organization settings > Artifacts, and turning it off stops both the invited people and their Claude from opening the doc.